Before blocking out an afternoon, a plant manager wants to know which topics the setup conversation will cover and in what sequence.

The onboarding interview of the Claude for Manufacturing plugin runs ten groups in a fixed order:

1. Systems
2. Documents
3. Export folder and dropped files
4. Time configuration
5. Vocabulary and report depth
6. Sites
7. Capability profile and machining data
8. Standards, clauses and approved suppliers
9. Templates
10. Commercial rates

This order front-loads what can be read rather than asked, so the user answers fewer questions. Documents come second and are collected in bulk, classified and mined. Export files come third and are read, then confirmed one at a time. By group 7, the questions are mostly confirm-or-correct where a routing or asset register came in earlier.